**`error.details.error_code` on thread errors**

`error.details.error_code` is the field to inspect when a continue request on a Claude API message thread (beta header `message-threads-2026-08-12`) returns a 404. The value `thread_not_found` means that the API can't continue the thread, and the response gives no reason. Read the field before replaying, that is, before resending the full conversation in a new create request. A request that names a nonexistent model also gets a 404, so the status alone doesn't justify a replay.